`failure` and `success` are the `status` values to act on after validating a customer-managed encryption key (CMEK) with the Claude Platform Admin API request `POST /v1/organizations/external_keys/{external_key_id}/validate`. On `failure` with an `error` message that says to try again, do what it says and validate once more. On `failure` with any other message, turn to CMEK troubleshooting. On `success`, go on to check every workspace that uses the key: validation tests one workspace at most, and your key management service might refuse the rest.